**When Claude can't open a file or omits email from a list**

On an Enterprise plan, a member may find that Claude won't open a file or email, or that a mail folder list skips some messages, although the items open normally in Microsoft 365. This happens when the organization blocks Microsoft Purview sensitivity labels. The Microsoft 365 connector turns away anything with a blocked label and anything whose label it can't work out, a password-protected file for example. Owners and Primary Owners pick the labels and can review them in Organization settings > Data and privacy under Blocked sensitivity labels.